Raj has handed the day-to-day running of his library system's Claude for Government tenant to two coworkers. He wants to step back cleanly before moving to another project, so he opens the Admins page to take his own name off and finds he can't.

This is how the tenant administrator list works. Tenant administrators, the people with access to the tenant admin portal, cannot remove themselves from it. Raj needs to ask one of the other tenant administrators to do it for him. That coworker opens the Admins page and clicks **Remove** next to Raj's name. The removal takes effect immediately, and Raj keeps his account and any organization role he has.